**Failed a Claude Academy quiz twice. How many tries left?**

As many as you want, because Claude Academy quizzes have no retake limit. Every attempt is graded fresh, and your two failed attempts will never count against you.

One condition can delay a retake. Academy has a daily limit on completion badges, the credentials you earn by passing a course's quizzes. If you've reached that limit, quizzes in courses where you don't have the badge yet stay closed until midnight US Pacific time. After that they open again and you can make your next attempt.